Dev committed a release checklist skill to his repository. It is available in this week's tasks, but a long-running task he began in September 2026 does not load it.

Claude Code Projects (public beta) runs each task in a thread, and a cloud thread normally loads the skills, agents, and commands under `.claude/` from every project repository. Some threads skip them, in cases such as these:

- The thread started before October 1, 2026.
- The thread started before December 8, 2026, and a repository name other than `.github` or `.permissions` starts with a dot.

Dev's September thread falls under the first case. The fix for both is to ask Claude to start a new thread. Threads in a self-hosted environment also skip these items, and there they must be added to the runner image.